**Is this command safe to run as a test?**

*I inherited a script for our Claude Enterprise org and want to see what this line does:*

```bash
curl --fail-with-body -sS -X DELETE \
  "https://api.anthropic.com/v1/compliance/apps/chats/claude_chat_01H5CWunD7RpVJ5bHa8RCkja" \
  -H "x-api-key: $ANTHROPIC_COMPLIANCE_ACCESS_KEY" \
  -H "anthropic-version: 2026-10-21"
```

Don't run it to experiment. That line is the Compliance API's Delete chat call. It permanently removes the chat with that ID, every message in it, and any attached files, and it cannot be undone. It needs a Compliance Access Key holding `delete:compliance_user_data`, and you should have explicit authorization before you run it. On success the response is:

```json
{
  "id": "claude_chat_01H5CWunD7RpVJ5bHa8RCkja",
  "type": "claude_chat_deleted"
}
```